**The process-optimization skill and its analysis framework**

Anthropic's GitHub repository anthropics/knowledge-work-plugins contains an Operations plugin. It is designed primarily for Cowork, Anthropic's agentic desktop application, and it also works in Claude Code. One of its skills is named `process-optimization`. The skill is a file of written instructions for Claude, stored at `operations/skills/process-optimization/SKILL.md`, and its purpose is to analyze existing business processes and recommend improvements to them.

The skill organizes the analysis into four numbered steps: Map Current State, Identify Waste, Design Future State, and Measure Impact. The first two steps examine the process as it exists. The third redesigns it, and the fourth deals with what the redesign gains.

Mapping the current state means recording how the work is done now. The skill instructs Claude to document every step, every decision point and every handoff. Claude is also told to identify who does what and how long each step takes, and to note the manual steps, the approvals and the waiting times.

The second step looks for waste, which the skill divides into five kinds. Waiting is time spent in queues or waiting for approvals. Rework covers steps that fail and need to be redone. Handoffs form a category of their own. Over-processing refers to steps that add no value, and manual work refers to tasks that could be automated. Several items recorded during mapping correspond directly to these categories: handoffs, waiting times and manual steps appear both in the map and in the list of waste.